**Q: I've never used Allium and can't tell which table has what, or what half the columns mean. Can the Allium plugin for Claude answer questions about Allium itself?**

A: Yes, the plugin includes an agent for this, named `docs-expert`. Its description says to use it for questions about Allium itself. Your two problems are on its list: which table holds the data, and what a column means. The agent also handles what data exists in the first place, which product to use, what chains are covered and how the APIs behave. These are questions about Allium's data, products and interfaces, which makes `docs-expert` the agent that fits a newcomer trying to find the right table.